# Orientation: The nextflow-development Skill's Troubleshooting Reference

**Where it lives.** The file is `bio-research/skills/nextflow-development/references/troubleshooting.md` in the GitHub repository anthropics/knowledge-work-plugins. It is a reference of the nextflow-development skill in the bio-research plugin.

**What it is for.** It describes itself as "Quick fixes for common nf-core pipeline issues."

**How it is organized.** Its contents list has eight headings:

- Exit Codes
- HPC/Singularity Issues
- Pipeline Failures
- RNA-seq Specific
- Sarek Specific
- ATAC-seq Specific
- Resource Management
- Getting Help

**What an entry looks like.** The HPC/Singularity part is a representative case. HPC stands for high-performance computing, and Singularity is the alternative to Docker for running a pipeline's containers. On an HPC system that lacks Docker, the pipeline is launched with `nextflow run nf-core/<pipeline> -profile singularity ...`. Cache issues with Singularity are handled by two lines, of which the first sets the cache location and the second creates it:

```bash
export NXF_SINGULARITY_CACHEDIR="$HOME/.singularity/cache"
mkdir -p $NXF_SINGULARITY_CACHEDIR
```

**How it ends.** The last heading, Getting Help, gives a numbered route to further help:

1. Look in `.nextflow.log` for the details of the error.
2. Search the nf-core Slack, whose link is https://nf-co.re/join.
3. Open a GitHub issue at https://github.com/nf-core/<pipeline>/issues.